Someone who wants to find out whether Anthropic's Claude models fit a particular use case can try them and assess the results in Amazon Bedrock. Claude models are among the foundation models available on that fully managed service, and both experimentation and evaluation for a user's own purpose are supported there. Access runs through the single API that Amazon Bedrock provides for the models it offers.